**Worked example: four verdicts from a Claude 3.5 Sonnet judge**

In the recorded evaluation of the Claude Cookbook guide on retrieval augmented generation (July 2, 2024), Claude 3.5 Sonnet checked answers written by Claude 3 Haiku against reference answers. It generally passed rewording and harmless extra detail, and it failed contradictions and critical omissions. Four cases show the rule at work.

1. **Overload errors: correct.** The reference said an `overloaded_error` event in a Claude API stream "would normally correspond to" HTTP 529 in a non-streaming context. The generated answer was phrased less formally but gave the same code, so it passed.

2. **Embedding format: correct.** The reference listed two options in an embeddings request: leave the format unspecified to receive lists of floating-point numbers, or set "base64" to receive Base64 encodings. The generated answer put both in bullet points, and the change in layout did not matter.

3. **Shaping a response: correct.** The reference explained that a developer can pre-fill part of Claude's response in the last position of the messages list, and can set `max_tokens` to a value such as 1 for a very short reply. The judge treated "last position" and the example value of 1 as minor details, and it passed the generated answer for capturing pre-filling and `max_tokens`.

4. **Text delta fields: incorrect.** The reference named `index` and `delta` as the two required fields of a streaming text delta event. The generated answer named `type` and `text`, which are nested inside `delta`. The judge called this a substantive difference, because `index` was missing and the nested fields were promoted to the top level.